Two failure modes appeared when n8n compared models for assembling workflows through function calls: some models leaned on the calls too heavily, and others skipped them altogether. The model n8n picked avoided both, following instructions consistently and using tools the way they were meant to be used, a balance the team termed a "sweet spot." That model was Claude, now behind n8n's AI Workflow Builder. These are n8n's findings as reported in a Claude customer case study, which names Claude Sonnet 4.5 only as the model its prompts were later tailored to.